**Create a Dream on Claude Platform on AWS**

On Claude Platform on AWS, the beta Create a Dream endpoint is `https://aws-external-anthropic.$AWS_REGION.api.aws/v1/dreams`. It starts an asynchronous job that reorganizes a memory store using past sessions. The curl request is signed with `--aws-sigv4` and with AWS keys passed to `--user`. It also sends the session token, the workspace ID, the API version, and the required beta header. IDs and the model value below are placeholders.

```bash
curl https://aws-external-anthropic.$AWS_REGION.api.aws/v1/dreams \
    -H 'Content-Type: application/json' \
    -H 'anthropic-version: 2026-10-21' \
    -H 'anthropic-beta: dreaming-2026-04-21' \
    --aws-sigv4 "aws:amz:$AWS_REGION:aws-external-anthropic" \
    --user "$AWS_ACCESS_KEY_ID:$AWS_SECRET_ACCESS_KEY" \
    -H "x-amz-security-token: $AWS_SESSION_TOKEN" \
    -H "anthropic-workspace-id: $ANTHROPIC_AWS_WORKSPACE_ID" \
    -d '{
          "inputs": [
            {"type": "memory_store", "memory_store_id": "memstore_..."},
            {"type": "sessions", "session_ids": ["sesn_..."]}
          ],
          "model": "string"
        }'
```